**Code review: permissions for a cleanup job on Claude Platform on AWS**

The job under review runs against Claude Platform on AWS, where IAM actions in the `aws-external-anthropic` namespace authorize API routes. It makes these calls:

```text
GET    /v1/vaults
GET    /v1/vaults/{id}/credentials
DELETE /v1/vaults/{id}/credentials/{id}
GET    /v1/memory_stores
GET    /v1/memory_stores/{id}/memories
DELETE /v1/memory_stores/{id}/memories/{id}
```

The author proposed these actions:

```text
ListVaults
DeleteVault
ListMemoryStores
DeleteMemoryStore
```

**Comment 1.** `DeleteVault` is the wrong grant. It maps to `DELETE /v1/vaults/{id}`, the route for the vault itself. Deleting a credential needs `UpdateVault`, which also covers creating, updating and archiving credentials, plus `POST /v1/vaults/{id}`.

**Comment 2.** `ListVaults` maps to `GET /v1/vaults`. Listing or reading the credentials in a vault needs `GetVault`, the same action as `GET /v1/vaults/{id}`. The job can do without `CreateVault` (`POST /v1/vaults`) and `ArchiveVault` (`POST /v1/vaults/{id}/archive`).

**Comment 3.** The memory side has the same mistake. `DeleteMemoryStore` authorizes `DELETE /v1/memory_stores/{id}`, whereas a single memory is deleted under `UpdateMemoryStore`. That action also allows `POST /v1/memory_stores/{id}`, creating and updating memories, and redacting a memory version.

**Comment 4.** `ListMemoryStores` maps to `GET /v1/memory_stores`. Add `GetMemoryStore`, which covers `GET /v1/memory_stores/{id}` along with reads of memories and memory versions. Leaving out `CreateMemoryStore` (`POST /v1/memory_stores`) and `ArchiveMemoryStore` (`POST /v1/memory_stores/{id}/archive`) is correct.

The revised list is:

```text
ListVaults
GetVault
UpdateVault
ListMemoryStores
GetMemoryStore
UpdateMemoryStore
```